**Q: I assumed cloud providers always rename models. What prefix or suffix do I add to the model name when I switch my Python code to `AnthropicGoogleCloud`?**

None. `AnthropicGoogleCloud`, the Anthropic Python SDK client for Claude Models on Google Cloud (Anthropic managed), takes the same first-party model identifiers that you pass to the standard `Anthropic` client. If your code already says `claude-haiku-5-5`, leave that string as it is and change only how the client is built:

```python
from anthropic import AnthropicGoogleCloud

client = AnthropicGoogleCloud(
    project="your-gcp-project",
    location="us-central1",
    workspace_id="wrkspc_...",
)

message = client.messages.create(
    model="claude-haiku-5-5",
    max_tokens=1024,
    messages=[{"role": "user", "content": "Hello!"}],
)
```

The Google-specific settings go in the constructor, and the `model` value stays a first-party identifier.